**Q: What does a failed workflow run look like on the wire, and what should my parser do with types it has never seen?**

In Claude Managed Agents (beta), a workflow run is the execution of a program that an agent writes to coordinate many agents. When one ends in error, the `result` on its `workflow_run.status_ended` event has this shape:

```json
{"type": "error", "error": {"type": "timeout_error", "message": "..."}}
```

The `message` string is safe to log. Give your parser two fallbacks. If `result.type` is a value you don't recognize, treat the run as having ended some other way. If `error.type` is unfamiliar, treat it as an error. Note the difference between the two: an unknown outer type means only that the run is over, while an unknown inner type still counts as a failure.